Ravi's team at a customer-service vendor received a case from Anthropic containing several flagged messages. In their judgment one broke a policy and the rest did not. Ravi needs a way to state a finding for a particular message.

The Claude platform's beta Compliance API has an object for this. `BetaComplianceReviewVerdictParam` is the caller's conclusion on one message of a review case. Each flagged message is a `BetaComplianceReviewTranscript`, found among the case's `transcripts`. The verdict points to its message through `item_id`, a string that must be the `item_id` of one of those transcripts, and it carries a `determination` of `"violation"` or `"no_violation"`:

```json
{
  "determination": "no_violation",
  "item_id": "<item_id of a transcript>"
}
```

For the message that broke a policy, Ravi uses its `item_id` with `"violation"`.